Adding `eager_input_streaming` to a tool asks the Claude API to stream that tool's input without buffering it first. Whether the request succeeds can depend on what sits between the client and the API, because a proxy or gateway may reject the field. For code configured with a custom `base_url`, the rule is to omit the field unless someone confirms that the upstream is the real API. The line to leave out of the tool definition in that case is this one:

```json
"eager_input_streaming": true
```